Two colleagues at a developer-tools company disagree about a draft change to the Model Context Protocol (MCP). Jin says it removes real friction for implementers. Oksana says it adds something that can hardly ever be taken back. To settle the matter, they start building a spreadsheet that scores the protocol's values from most to least important.

No such ranking exists. Jin's argument rests on the MCP design principle "pragmatism over purity," and Oksana's rests on "stability over velocity." When two MCP design principles conflict, they are weighed against each other, not ranked, so neither one wins automatically. The pair should drop the spreadsheet and describe the actual tradeoff in their Specification Enhancement Proposal (SEP): how much friction is removed, and what permanent cost client implementers would carry. Where the proposal cuts against a principle, it should say so and argue why.